The Instrument Data to Allotrope skill, whose package name is `instrument-data-to-allotrope`, is a skill for Claude that reformats laboratory data. It takes the raw output files that lab instruments produce, including CSV, Excel and TXT files, and converts them into one of two targets. The first is JSON in the standardized Allotrope Simple Model format, abbreviated ASM. The second is a flattened 2D CSV.